"A million tokens of context only matters if the model can recall the right details and reason across them," Anthropic wrote when 1M context became generally available. As evidence of long context that holds up, it reported a score of 78.3% on MRCR v2 and said no other frontier model scored higher at that context length. The model that earned the score was Claude Opus 4.6.